Reviewing a list of search results, a junior advisor notices an account whose owner has a different surname from the clients she asked about. She wonders whether it appeared by mistake and should have been filtered out before she saw it.

It was meant to be there. The Claude for Financial Advisors plugin from Anthropic has rules for account-only systems, meaning systems such as custodians that record accounts and owners but not households. Those rules tell Claude to show the advisor every account the name search returned, even one whose owner's name doesn't match. Each entry carries three details: the owner's name, the masked account number, and the city and state the system gives. Claude then asks which accounts belong to the household. A mismatched name is not grounds for hiding an account, since an account under a maiden name, for example, can still belong.